The `signature` of a thinking block has to survive the round trip when an assistant turn is fed back to the Anthropic Messages API on the next request. Claude requires the content blocks it sent to return unchanged, and the signature is part of that requirement. The Rust MCP (Model Context Protocol) client tutorial, docs version 2026-07-28, follows this rule with `claude-haiku-5-5`. Reserialising blocks through a narrower type is the hazard, because any field that the type does not model is dropped.